`ChannelMessage.Read.All`, `OnlineMeetingTranscript.Read.All`, `User.Read.All`, and the OneNote scopes need admin consent in Microsoft Entra before they are added to the `scope` field of the local Microsoft 365 connector for Claude Desktop. The order matters: grant consent first, then list the scope. While the connector requests one of these scopes without consent, Microsoft Entra does not simply omit it from the token. It refuses the entire token request and returns `AADSTS65001`.